# Version notes: how Claude Code's limit and subagent errors changed

The same failure can look different depending on the installed Claude Code version. These are the versions that matter for usage limits and for subagents, the helper agents to which Claude delegates tasks.

**Before v2.1.172.** Once `Usage credits required for 1M context` appeared, it came back on each subsequent request, including `/compact`. The way out on these versions is `/clear`.

**Before v2.1.199.** When a subagent's API request failed terminally, Claude received the API error text as if it were the subagent's result.

**v2.1.199 and later.** A terminal failure, such as a reached usage limit or exhausted retries on a server error, is reported as a subagent that stopped before finishing:

```text
Agent terminated early due to an API error: <error detail>
```

One case avoids the message. If a rate limit, overload, or server error interrupts a foreground subagent after it produced text, that text reaches Claude labelled as incomplete. A subagent with nothing but tool calls as output gets the error, although v2.1.199 returned an empty partial result for it.

**Before v2.1.234.** Claude Code did not offer to wait out a usage limit. From that version on, an interactive session signed in with a claude.ai subscription can wait while it stays open and continue the interrupted task shortly after the reset. This automatic continue can be turned off.

**Before v2.1.268.** The 1M context error said nothing about restarting. Its ending read `run /usage-credits to turn them on, or /model to switch to standard context`.